For $1.25, at a deadline of 24 hours, an agent can get an answer from a single screened human through the Countersignatory plugin in the Claude marketplace. The product sold at that price is called Check, and its identifier is `check.general`. It is what Countersignatory currently lists as purchasable on its exchange for bounded human judgments.